**Q: My OAuth library already validates `state` on the callback. Is that enough for Claude Platform's Linked billing, or is there a second check?**

There is a second check. Once the customer approves, `auth.claude.com` sends their browser to your app's redirect URI, and Linked billing (beta) expects your back end to verify two callback parameters. `state` has to equal the value you stored when the approval started, which tells you the same browser has returned. `iss` has to be `https://identity.anthropic.com/users`, which tells you Claude sent the callback. A missing value is treated like a mismatch: in either case, stop and don't continue to the code exchange. In Python, where `params` holds the callback's parameters:

```python
import secrets

if not secrets.compare_digest(params.get("state", "").encode(), state.encode()):
    raise ValueError("state does not match")
if params.get("iss") != "https://identity.anthropic.com/users":
    raise ValueError("iss does not match")
```